Before launch, a QA engineer named Darnell must review a Node.js service that receives Zoom webhooks and calls Zoom's APIs through Rivet. He asks what is known to go wrong with this kind of backend.

The partner-built Zoom plugin for Claude names four key risks in its "Rivet Event-Driven API Orchestrator" guide:

- Incorrect per-module endpoint port mapping.
- OAuth redirect/state mismatch.
- Scope mismatch for endpoint calls.
- Event payload drift across versions.

Darnell can make one review question from each. The pattern allows more than one Rivet module client, so he asks whether each module's endpoint is mapped to the correct port. He then checks that the OAuth redirect and state match, that the scopes fit the endpoint calls being made, and whether event payloads have drifted across versions.